**Q: Once Claude has the data in hand, what does the actual analysis in the Data Analyst plugin's `/analyze` consist of?**

The third step of the `/analyze` skill, part of Anthropic's Data Analyst plugin, gives Claude four instructions. It should calculate the relevant metrics, aggregations and comparisons. It should identify patterns, trends, outliers and anomalies in the data. Comparison across dimensions is also called for, and the skill names time periods, segments and categories as the dimensions in mind. Finally, when an analysis is complex, Claude is to break the problem into sub-questions and address each one. This step sits after data gathering and before the validation checks.